Access to curated data and sophisticated algorithms from within an AI environment is what one Claude Marketplace listing says its server provides. It reaches those resources by bringing together Wolfram Language and Wolfram|Alpha. The server that performs this integration is the Wolfram MCP Server, which appears in the marketplace under the name Wolfram and can be added to Claude.